**Three levels of nesting for one line of chat**

A sentence typed by a user travels to a Claude Managed Agents (beta) session three layers deep. The innermost layer is a block of the form `{"type": "text", "text": ...}`. That block goes in the `content` array of an event whose `type` is `user.message`, and the event goes in an outer array called `events`.

```json
{"events": [{"type": "user.message", "content": [{"type": "text", "text": "Summarize the open pull requests."}]}]}
```

Even a single message keeps the outer array. This wrapped shape is the SendEvents request body, and the Go SDK method for sending events is `client.Beta.Sessions.Events.Send`.